**Architecture decision record: 1-hour cache TTL for the product-manual assistant**

*Context.* The service sends a long product manual as its system prompt to the Claude API, followed by a different question each time. Questions arrive in clusters with gaps of 15 to 40 minutes. Prompt caching lets repeat requests read the manual at a discount, as long as the entry's lifetime (TTL) has not run out.

*Options.* The default marker, `{"type": "ephemeral"}`, lasts 5 minutes and bills the write at 1.25× base input. Adding `"ttl": "1h"` extends the lifetime to an hour and raises the write to 2×.

*Analysis.* Our model reads cached tokens at about 0.1×. At that rate the short TTL pays back on the second request (1.35× against 2× uncached), whereas the long one needs at least three (2.2× against 3×). The short entry would expire in each of our gaps and be rewritten, while the long one survives them.

*Decision.* Use the 1-hour TTL with an explicit breakpoint:

```json
"system": [
  {"type": "text", "text": "<manual>", "cache_control": {"type": "ephemeral", "ttl": "1h"}}
]
```

*Rejected.* Passing `cache_control` at the top level of `messages.create()` is simplest, but it marks the last cacheable block, and ours is the varying question. The explicit marker uses one of the 4 breakpoints allowed per request.

*Revisit when the model changes.* Read prices differ, and the break-evens move proportionally with them:

- 0.05×: Claude Opus 5.6 and Claude Opus 5.5 ($0.20/MTok); Claude Sonnet 5.6 and Claude Sonnet 5.5 ($0.10/MTok)
- 0.025×: Claude Fable 5.2 and Claude Mythos 5.2 ($0.20/MTok); Claude Fable 5.1 and Claude Mythos 5.1 ($0.25/MTok)